Open VSX is an extension marketplace that carries the Claude Code extension for other editors built on VS Code. The listing is at https://open-vsx.org/extension/Anthropic/claude-code. Like other extension marketplaces, Open VSX is third-party software: Anthropic submits the extension there for publication but doesn't endorse, maintain, or audit the marketplace.